**Reading size and pixel planes from a raw Zoom frame**

Processing a raw frame from the Zoom Meeting SDK for Windows means reading its width, its height and three separate planes, because frames come in YUV420 format, also called I420. Brightness (Y) comes from `GetYBuffer()`, blue-difference (U) from `GetUBuffer()` and red-difference (V) from `GetVBuffer()`. The dimensions are read with `GetStreamWidth()` and `GetStreamHeight()`. The zoom-meeting-sdk-windows skill in the partner-built Zoom plugin calls these five methods on the frame object, a `YUVRawDataI420`.

```cpp
void onRawDataFrameReceived(YUVRawDataI420* data) override {
    if (!data) return;
    int width = data->GetStreamWidth();
    int height = data->GetStreamHeight();
    // planes: data->GetYBuffer(), data->GetUBuffer(), data->GetVBuffer()
}
```